# The Message object returned by the Claude Messages API

A successful call to `POST /v1/messages`, the Create a Message endpoint of the Claude Messages API, returns one `Message` object. Its `type` is always the string `"message"`. Its `id` is a unique string identifier, and the format and length of these IDs may change over time, so code should not depend on a fixed pattern or size.

What the model generated is in `content`, which is an array of content blocks and never a bare string. Each block has a `type` that determines which other fields it carries. A short plain reply looks like this:

```json
[{"type": "text", "text": "Hi, I'm Claude."}]
```

Besides `text`, the block types include `thinking`, `redacted_thinking`, `tool_use`, `server_tool_use`, `web_search_tool_result` and `web_fetch_tool_result`.

When the request's `messages` end with an `assistant` turn, a technique called prefill, `content` continues directly from that turn. Consider this input:

```json
[
  {"role": "user", "content": "What's the Greek name for Sun? (A) Sol (B) Helios (C) Sun"},
  {"role": "assistant", "content": "The best answer is ("}
]
```

The response `content` might then be `[{"type": "text", "text": "B)"}]`. Prefill constrains the output, but some models do not support it, and on those models a request ending in a partial `assistant` response returns a 400 error.

The `Message` also has a `container` field. It is non-null if a container tool, such as code execution, was used in the request. In that case it reports the container's `id`, the `expires_at` date-time at which the container will expire, and `skills`, which is an array of the skills loaded in the container or null.